**Which parts of the Claude API are still beta?**

*Doing a design review. I need to flag every Claude API we might depend on that's in beta, and say what each is for.*

Flag these three, and note that beta features are accessed through beta headers:

- **Agents API:** defines reusable, versioned agent configurations for Claude Managed Agents (`POST /v1/agents`, `GET /v1/agents`).
- **Environments API:** configures sandbox templates for agent sessions (`POST /v1/environments`, `GET /v1/environments`).
- **Sessions API:** runs stateful agent sessions in managed cloud sandboxes (`POST /v1/sessions`, `GET /v1/sessions/{id}/events/stream`).

The Messages, Message Batches, Token Counting, Models, Files and Skills APIs sit outside this beta group.